**Q: I've got an idea for a new skill in the TRES Finance plugin. I believe I can send that from inside Claude Code, the same way as a bug report?**

You can. The TRES Finance plugin takes feedback directly in Claude Code through its `tres-request-skill-update` skill, and new skill ideas are one of the accepted kinds. The others are bug reports, feature requests, skill improvements, MCP issues and positive feedback, about any part of the plugin.

The skill guides you through articulating feedback that is clear and actionable. It then saves the result via the TRES MCP, the connector bundled with the plugin, so the team can review it.